One clear objective per command is a way to handle complex work with an agentic coding tool, meaning an AI assistant that carries out multi-step programming tasks. A developer might send "Create the database schema," follow it with "implement product catalog API," and finish with "add shopping cart functionality." This practice of sequential prompting is recommended by Anthropic in "How to scale agentic coding across your engineering organization," its article on spreading tools such as Claude Code across teams.